**Product spec: an internal admin console for Claude Managed Agents**

The console lets engineers manage environments (reusable templates for the containers where agent tools run) and prepare the resources attached to a session.

**Environment actions.** Each control maps to one of the six operations in the environments API.

| Control | Request |
| --- | --- |
| New | `POST /v1/environments` |
| Table view | `GET /v1/environments` |
| Detail view | `GET /v1/environments/{id}` |
| Save changes | `POST /v1/environments/{id}` |
| Delete | `DELETE /v1/environments/{id}` |
| Archive | `POST /v1/environments/{id}/archive` |

Detail view, Save changes and Delete hit one path and differ only by method. Save changes must send `POST`.

**Hosting selector.** The form offers cloud or self-hosted. Choosing self-hosted submits `config: {type: "self_hosted"}`. Help text beside the option should read: "Pick this when tool execution has to happen in our infrastructure. The agent loop continues to run at Anthropic." The wording matters because users may otherwise assume that the entire agent moves.

**Resource picker.** The session form validates counts before submitting:

- It rejects a 1,000th file, since a session accepts 999 file resources at most.
- It rejects a ninth `memory_store` resource, since the cap is 8.
- It allows several GitHub repositories on the same session.

**Self-hosted notice.** When the selected environment is self-hosted, the picker shows a warning that cloud behavior should not be assumed. In a self-hosted sandbox, `file` and `github_repository` resources are mounted differently, and memory stores behave differently as well.